**A connector tool that a Claude user can't unblock**

A member of an organization may find that an interactive connector's tool in Claude is blocked and that they have no way to override the block. On Team and Enterprise plans, this is how an organization-level restriction behaves: it reaches every person in the organization who uses the connector. The same control serves an organization that wants a service's app kept out of all its members' conversations without asking each person to change a setting. The role that can set this block is the organization's Owner.